`traces.content_mode` of `anthropic_beta_telemetry_destination`, which decides what an OpenTelemetry destination's exported spans contain, does not reset when it is removed from an Anthropic Terraform provider configuration. The destination keeps its current value, so one set to `content` keeps exporting content: model prompts, responses, and tool inputs and outputs. To go back, set the value explicitly:

```terraform
traces = { content_mode = "metadata_only" }
```